The amendment-history skill in Anthropic's claude-for-legal commercial-legal plugin checks `## Matter workspaces` in the practice-level CLAUDE.md. If `Enabled` is `✗`, the default for in-house users, it uses practice-level context. If enabled with no active matter, Claude asks which matter applies, pointing to `/commercial-legal:matter-workspace switch <slug>`. It then loads that matter's `matter.md`, writes outputs to `~/.claude/plugins/config/claude-for-legal/commercial-legal/matters/<matter-slug>/`, and never reads another matter's files unless `Cross-matter context` is `on`.